An office-supplies wholesaler's finance lead is about to send a sales summary to his director. A few very large orders were left out of the averages, and he wonders whether the summary needs to mention that. Under the statistical-analysis skill in Anthropic's Data Analyst plugin, it does: the skill tells Claude to report what it did with outliers, meaning values far from the rest of the data. The skill's illustrative sentence reads: "We excluded 47 records (0.3%) with transaction amounts >$50K, which represent bulk enterprise orders analyzed separately." That one sentence carries five pieces of information. It gives the number of records excluded, their share of the data as a percentage, the cutoff that was applied, what the records represent, and the fact that they were analyzed on their own. The finance lead's note would follow the same pattern with his own figures.